Getting marked text from a supported Claude model generally takes no edits to how an application sends Claude API requests or processes the replies. The mark is Anthropic's text watermark. Edits become relevant only when an application depends on that watermark and also sends `top_k`, `top_p`, or `temperature`, which are sampling settings. In that case the three should be dropped from calls to Claude Haiku 4.5, Claude Sonnet 4.5, Claude Opus 4.5, Claude Sonnet 4.6, Claude Opus 4.6, or Claude Opus 3, the last of which is accessed on request.